**Q: My parser labels both Access Transparency event types "employee viewed content." The fields match, so is one label fine?**

Share the parser but split the label, because the triggers differ. `anthropic_access` requires a human at Anthropic to view the content. `cmek_preserve` is written when content is preserved beyond the standard retention window, whether a human reviewer or an automated safety pipeline initiated that. It is the only event automated processing can initiate, so it does not prove a person looked. Fetch preservation events from the Compliance API by type:

```bash
curl --fail-with-body -sS -G \
  "https://api.anthropic.com/v1/compliance/activities" \
  --data-urlencode "activity_types[]=cmek_preserve" \
  --data-urlencode "limit=50" \
  -H "x-api-key: $ANTHROPIC_COMPLIANCE_ACCESS_KEY" \
  -H "anthropic-version: 2026-10-21"
```